The Claude Academy course "Claude with Google Cloud's Vertex AI" includes 9 quizzes and lists a completion badge. Eight of the quizzes close the course's eight topic sections, one per section: accessing Claude with the API, prompt evaluation, prompt engineering techniques, tool use with Claude, Retrieval Augmented Generation, features of Claude, Model Context Protocol, and agents and workflows. The remaining one is the final assessment quiz.